**Q: If I split a task among subagents, it automatically finishes faster because they all run at once, correct?**

Not automatically. Anthropic's April 2026 article "Multi-agent coordination patterns: Five approaches and when to use them" addresses this for the orchestrator-subagent pattern, in which a lead agent dispatches subtasks to subagents and synthesizes their results. Unless the subagents are explicitly parallelized, they run one after another. Anthropic lists this sequential execution as a limit on throughput. A system in that state incurs the token costs of running multiple agents without the speed benefit, so getting that benefit depends on explicitly parallelizing the subagents.